**Someone told me the advisor tool gave a 23-point jump on a coding benchmark. Is that accurate?**

The number is right, but the mechanism needs a correction. On DeepSWE, a set of 113 original long-horizon coding tasks across five languages with program-based verifiers, a low-effort Claude Sonnet 5 executor paired with an advisor scored 23 points above the same executor alone. The executor is the model doing the task, and the advisor is a second model it consults. Those pairings ran on August 7, 2026, two runs each, and they used a client-side advisor loop rather than the advisor tool, with identical accounting. The executor was Claude Sonnet 5, not Claude Sonnet 5.5.